No "consensus model", no driving question framing and no references to OpenSciEd units or lessons may appear in a science plan for a teacher who has shown no sign of using that curriculum. OpenSciEd materials from the Learning Commons Knowledge Graph still help calibrate quality as an HQIM (high-quality instructional materials) design exemplar, through their task logic, practice foci and choice of phenomenon, while the content Claude writes is original. The `k12-lesson-plan-creation` skill in anthropics/k12-teacher-skills sets this rule for teachers it treats as "not OSE-confirmed".